**Check, correct, check again**

Output quality improves greatly when the instructions in an Agent Skill on Claude Platform have Claude check its work, correct whatever the check found, and run the check once more. Code is not a precondition. Running a validation script does the job where the Skill includes code, and comparing a draft with a reference document does it where the Skill has none. In either form the cycle is summarized as "run validator → fix errors → repeat", and it is known as a feedback loop.